**What goes in the confirmation dialog for a chat delete?**

*I'm adding a "this will remove…" prompt to an admin tool that calls Delete chat in the Compliance API. What should the prompt list so it's accurate?*

List the chat, its messages, and any files attached to those messages. State that the action cannot be reversed and that the chat will stop appearing in list responses. For a chat in the unified Claude experience, add the sessions in the cloud that were started for that chat, since those are deleted as well. Do not promise more than that: sessions that those sessions started in turn are left in place, and other related content can remain. The endpoint is for Claude Enterprise organizations and requires `delete:compliance_user_data`.